**What's the right retry logic for a 529 when paging through lists on self-hosted Claude Managed Agents?**

*Our export job fires many list requests in parallel with big pages. During busy periods some come back 529, and we retry immediately.*

Immediate retries skip the wait that the server asks for. Under load, a self-hosted Claude Managed Agents server holds a list request for up to 60 seconds and then returns a `529` error. The response's `retry-after-ms` header gives the time to wait, so retry after that time has passed.

Your job's shape adds to the load as well. To reduce it, request smaller pages or send fewer requests at once, for example by capping how many list calls the export runs in parallel.